**Tenant administrators and funding**

Tenant administrators in Claude for government arrange funding with Anthropic for the billing account, which is the pool that pays for one or more organizations in the tenant. They are therefore the contact for organization owners on two billing subjects, credits and spend caps. Anthropic adds the credit to the account, and the tenant administrator sets the caps on an organization.